Nobody can predict when a birdwatcher will ask the next question. A field-guide app sees rapid bursts at a busy marsh and six-minute lulls in the woods, and its developer wants a per-session cost that stays about the same regardless, with no background timer to maintain.

The 1-hour duration of prompt caching on the Claude API fits. It costs more to write the repeated prefix (the species guide) than the 5-minute duration does, but short pauses don't expire it.

In Anthropic's 20-issue triage tests, Claude Fable 5.1 with the 1-hour cache cost $3.09 USD per session with no pauses, $2.96 USD with 10% of turns paused, and $3.01 USD with every turn paused 6 minutes. Claude Fable 5.2 cost $2.66, $2.82, and $2.61 USD on the same three schedules. With no pauses at all, the 5-minute cache was cheaper on both models.